**Keeping a dispatcher correct as tools overlap or grow**

A dispatcher that switches on the tool name alone can send a call to the wrong code. Your own `scroll` tool, for instance, could sit in the same Claude API request as the computer use action of that name, and later versions of the computer use toolset may introduce further actions. Unknown actions need an answer too: any computer action your application has withheld or doesn't implement gets a `tool_result` with `is_error: true`. With `computer_toolset_20260801`, the reliable routing key for a `tool_use` block is the combination of `toolset_name` and `name`.